**Skill frontmatter hooks in the Claude Code `/hooks` menu**

The `/hooks` menu in Claude Code lists configured hooks, but it leaves out hooks from a skill that hasn't been invoked in the session. To see a hook defined in a skill's frontmatter, invoke the skill yourself or ask Claude to invoke it, then run `/hooks` again. If the hook still isn't listed, look for other causes, such as frontmatter that didn't parse or one of the limits on skill hooks.